# Worked example: three approvals, three outcomes

An administrator at a Claude Enterprise organization works through three Connector Requests, each of which collects the members' requests for one directory connector. She calls `POST /v1/organizations/connector_requests/{directory_connector_id}/approve` with an Admin API key scoped to `write:connector_requests` and the header `anthropic-beta: ce-connectors-2026-09-16`. The Connectors API is in beta, and neither Claude Platform (Claude Console) organizations nor organizations with HIPAA readiness enabled can call it.

**First connector: success.** The response is HTTP 200 with a Connector Request object whose `type` is `"connector_request"` and whose `status` is `"approved"`. She records `connector_id`, the ID of the enabled Connector, along with the decision fields `resolution_id`, `resolved_at` and `resolved_by`. The object also includes `blocked`, `created_at`, `latest_requested_at` and `directory_connector`.

**Second connector: removed earlier.** This call returns HTTP 400 with error code `connector_previously_removed`. The organization once enabled the connector and later removed it. Only an owner in claude.ai can enable it again, so she passes it to one. Once the owner enables it, the Connector Request is approved.

**Third connector: already denied.** Another 400 arrives, this time with `connector_request_denied`. The request was denied, no member is waiting, and approval is therefore refused. She could have the connector enabled in claude.ai's settings. She takes the other route and removes the Connector Request Block, which was preventing members from asking for the connector. After a member asks again, the request is `pending`, a status in which the endpoint accepts the call, and she sends the approval once more.